**Q: I'm reading through Anthropic's teacher skills on GitHub. What does rule R7 in the science differentiation file cover?**

R7 is titled "Within-level progressive scaffolding." It appears in `references/science.md`, the file that the `k12-lesson-differentiation` skill loads for science lessons, in the repository anthropics/k12-teacher-skills. That skill adapts an existing lesson into below, at and above tiers, each with its own student worksheet.

The rule itself reads: "Each level's worksheet sequences tasks with progressive cognitive demand." So the progression happens inside a single tier's worksheet, from one task to the next, and applies to every level. R7 then spells this out in two parts: a fade pattern that reduces printed scaffolds across the below-level tasks, and a quality test that every above-level extension has to pass.